Hannah signs off on releases and wants a Claude Code slash command that fetches a deployment's details but leaves the final decision to her.

The "Manual-Only Command" example in the plugin-dev plugin's frontmatter reference follows that pattern:

```markdown
---
description: Approve production deployment
argument-hint: [deployment-id]
disable-model-invocation: true
allowed-tools: Bash(gh:*)
---

<!--
MANUAL APPROVAL REQUIRED
This command requires human judgment and cannot be automated.
-->

Review deployment $1 for production approval:

Deployment details: !`gh api /deployments/$1`

Verify:
- All tests passed
- Security scan clean
- Stakeholder approval
- Rollback plan ready

Type "APPROVED" to confirm deployment.
```

`disable-model-invocation: true` means only a user typing the command can start it, and the HTML comment explains why: human judgment is required. `argument-hint` documents one argument, the deployment ID, which `$1` passes into inline bash execution through !`gh api /deployments/$1`. `Bash(gh:*)` limits Bash to `gh` commands. The last line asks Hannah to type "APPROVED" to confirm.